Two tabs are open in an antiques-auction tracker built on `claude-opus-5`: the catalogue and one lot's detail page. Claude sends `ref_3` after the lot page has reloaded, the handler finds no such element, and the developer wonders why the API let the call through.

In the browser use tool (`browser_toolset_20260801`), an element reference is a tag from `read_page` or `find`. It applies only to the tab that produced it, and it expires when that tab navigates or its DOM changes materially. The API has no means of noticing a stale or unknown reference, so the application must report it as an error result:

```json
{
  "type": "tool_result",
  "tool_use_id": "toolu_01D7FLrfh4GYq7yT1ULFeyMV",
  "toolset_name": "browser",
  "is_error": true,
  "content": "Error: ref_3 is stale or not found on the current page. Re-read the page to get fresh references."
}
```

After that result, Claude reads the page again and works from the new references.